A release engineer needs to add her build pipeline's non-human identity to a Claude workspace, review which such identities are already there, and drop an old one.

The Claude API beta reference manages service account workspace members with five calls:

```
GET    /v1/organizations/workspaces/{workspace_id}/service_accounts
POST   /v1/organizations/workspaces/{workspace_id}/service_accounts
GET    /v1/organizations/workspaces/{workspace_id}/service_accounts/{service_account_id}
POST   /v1/organizations/workspaces/{workspace_id}/service_accounts/{service_account_id}
DELETE /v1/organizations/workspaces/{workspace_id}/service_accounts/{service_account_id}
```

On the shorter path, `GET` lists and `POST` creates. On the path that ends in a service account ID, `GET` retrieves, `POST` updates and `DELETE` deletes. She creates with the second call, reviews with the first and removes with the last. All five require an OAuth access token with the `org:admin` scope, and Admin API keys are not accepted, so she must obtain that token before she runs any of them.